Owen sells handmade leather goods and answers every customer himself from an ordinary inbox. He has no help desk software and no customer database, and he wonders whether a support assistant is any use to someone with nothing to plug in.

The marketplace listing for the Customer Support plugin for Claude describes two ways to use it. According to the listing, the richest experience comes from connecting four kinds of tools: a support platform, a CRM (customer relationship management system), a knowledge base and a project tracker. The listing also gives an alternative, which is to provide context manually and use the plugin's built-in frameworks. Owen can therefore take the second route, supplying the details of each customer's case himself. A larger team that already has those four tools would connect them instead.